**Q: Just installed gcloud. Can I run `gcloud auth print-access-token` right away and use the output to cURL Claude?**

Log in first. That command is indeed how you can get a token for cURL calls to Claude Models on Google Cloud (Google managed), but it draws on the gcloud CLI's own login. On a fresh install, run `gcloud auth login` or `gcloud init` before asking for the token:

```bash
gcloud auth login        # or: gcloud init
gcloud auth print-access-token
```

Don't confuse this with `gcloud auth application-default login`. That one sets up Application Default Credentials, which are what the Anthropic SDK client uses. Whichever identity you log in as also needs an IAM role containing the `aiplatform.endpoints.predict` permission, for example Agent Platform User (`roles/aiplatform.user`).